**An AWS account that outsiders can't enter**

A freight-tracking company wants its AWS account connected to its Anthropic organization. The engineer doing the work has waited a minute, retried, and ruled out every cause shown on screen, yet the check keeps failing.

The message is “Couldn’t verify access”, which Claude Platform's Verification Portal shows when it can't confirm access to a cloud account being linked. For AWS, one more cause is worth checking when none of the portal's listed causes fits: a resource control policy. Such a policy can stop principals from outside the AWS organization from assuming roles.

The engineer should take a specific question to the company's AWS admins: does a resource control policy block principals outside our AWS organization from assuming roles? This check belongs after the earlier steps, which are waiting a minute, clicking **Try again**, and working through the causes that the portal names.